# How to Step Down from a Role in the MCP Project

Leaving a role in the Model Context Protocol (MCP) project is treated as normal and healthy. SEP-2148, the MCP Contributor Ladder (created 2026-01-15, status Final, a record of the design as accepted), lets contributors step down for any reason and gives a three-step process.

1. **Notify the relevant leadership.** Depending on your role, that is a Working Group (WG) Lead, an Interest Group (IG) Facilitator, a Maintainer or a Core Maintainer.
2. **Help transition your ongoing work.**
3. **Move to emeritus status.**

## What emeritus means

Emeritus is the status of a contributor who has stepped down. The project recognizes you for what you contributed in the past. You carry no ongoing responsibilities, and you also hold no ongoing privileges. If you want to come back, you may return to active status with abbreviated re-onboarding.

## If you are a Community Moderator

Community Moderators, who handle moderation and Code of Conduct enforcement, may step down voluntarily at any time.

## How removal differs from stepping down

A role can also end without the holder choosing it. Two grounds apply to contributor roles in general: code of conduct violations and sustained non-participation. In those cases a role may be revoked, following appropriate review processes.

Moderators have their own removal rule. Core Maintainers may remove a Community Moderator who fails to uphold moderation standards or who violates the Code of Conduct.

A contributor who expects a long absence can use the voluntary route: tell the appropriate lead, hand over open work and take emeritus status, which keeps the option of an abbreviated return.